**The `cacheScope` field**

`cacheScope` is the field from the Model Context Protocol (MCP) proposal SEP-2549 (created 2026-04-09, Final) that controls who may cache a response. In the TypeScript `CacheableResult` interface it is declared as:

```typescript
cacheScope: "public" | "private";
```

The design mirrors HTTP `Cache-Control: public` versus `Cache-Control: private` and applies the same semantics at the MCP protocol level. With `"public"`, clients and shared intermediaries may serve the copy to any user, whereas `"private"` restricts caching to the requesting user's client. Consult the current MCP specification for authoritative requirements.